Whatever access a channel's agent holds through a Claude Tag federated connection is in effect open to everyone Claude answers there, Slack guests and another company's staff included. Size the grant for the whole channel, and widen the check for public channels shared across workspaces, since the same agent ID can be used by sessions in other channels. The underlying reason is that Claude's identity token carries no name of the requester.